# How to collect session metrics from a Claude Code self-hosted runner

The runner in a Claude Code self-hosted environment (public beta on Team and Enterprise plans) executes cloud sessions on your hosts. Every session runs in a separate child process that has its own OpenTelemetry metrics, and the runner's `--capacity` flag determines where those metrics appear.

**Step 1: check the capacity.** At the default, `--capacity 1`, the runner does not rewrite anything, and the session's child binds its own Prometheus endpoint on port 9464 as usual. The remaining steps describe `--capacity` above one, where the runner changes how child metrics are exposed.

**Step 2: set the exporter on the runner host.**

```text
OTEL_METRICS_EXPORTER=prometheus
```

**Step 3: enable telemetry in the session's environment.** Your wrapper script can set the variable, or you can place it in the runner's own environment, which sessions inherit.

```text
CLAUDE_CODE_ENABLE_TELEMETRY=1
```

**Step 4: scrape the runner's `/metrics` endpoint.** Each child's counter and gauge instruments now appear there next to the runner's own series. To deliver them, the runner rewrites the child's exporter so that it pushes over OTLP, the OpenTelemetry protocol, to a loopback-only receiver on the health port.

**Step 5: tell sessions apart by label.** The runner tags each passed-through series with `session_id` and `client_platform`.

Three limits explain most missing data. Histograms don't pass through. A child metric is dropped when its name would collide with the runner's own prefix. A session's series are evicted as soon as that session ends.